**Giving each Claude Code session its own cache file in Bash**

To keep one git cache per session, a Bash status line script for Claude Code derives the file path from the JSON that Claude Code pipes to it. The script first stores all of stdin with `input=$(cat)`. It then pulls out the session identifier with `SESSION_ID=$(echo "$input" | jq -r '.session_id')`. Finally it joins that value to a fixed prefix in `/tmp`, producing `CACHE_FILE="/tmp/statusline-git-cache-$SESSION_ID"`. Bash's `$$` is not used here, since it changes on every status line invocation.